**Q: New student here, just got access to Claude for Education. Apart from whatever Anthropic has set up, are there school rules about how I'm allowed to use it?**

There may be. Your university's organization can have its own internal policies on the usage of Claude for Education, and you should refer to your university's policies for guidance. Not every university necessarily has such policies, so check what yours has put in place. Any internal policies are a separate matter from the agreement between Anthropic and your university, which governs the use of your Claude for Education plan account. If you cannot find the relevant policy or are unsure how it applies to your account, ask your university's administrator.